Up to 30 days is how long container data can be kept when Claude runs code in its sandbox through the Claude API. The container is the sandboxed environment where Claude executes commands and creates or edits files. The feature that this retention period belongs to is the code execution tool, which falls outside zero data retention (ZDR) eligibility.